One option for an aquarium's visitor-questions agent takes several values at once. The developer has it working in YAML and now has to supply a similar multi-value option through an environment variable, where indented lines with dashes have no obvious equivalent.

A self-hosted Claude Managed Agents server accepts a list setting in two forms, depending on where it is given. In the settings file, the value is a YAML list. Under the setting's key, three placeholder values look like this:

```yaml
- first
- second
- third
```

In an environment variable, the same list is one comma-separated string:

```
first,second,third
```

A variable overrides the file when both are set, and a setting labeled "File only" has no variable. On the Docker Compose stack, leave file settings in the file unless Anthropic's instructions say to use a variable.